**Checking audience size before a Common Room action**

An action refuses a run with over 1,000 matching contacts, so a filter that large has to be tightened; one matching fewer than 5 prompts an offer to broaden it. The total comes from adding `"recordCount"` to properties in a commonroom_list_objects call with the final filter. Next to the number, the seller sees the filter in plain words, the exclusions applied, and 5 to 10 example rows, each with its qualifying signal. This is how the Common Room plugin's contact-actions skill previews filter runs.